**My Workflow call came back with `status: "async_launched"`, so it's running, right? Nothing ever happened afterward.**

Not necessarily. In the TypeScript Agent SDK, the `Workflow` tool hands back its `WorkflowOutput` as soon as it accepts the invocation, and the real result shows up later as a task completion. A launched status therefore only confirms acceptance. When the workflow script fails its syntax check, you still get `status: "async_launched"`, but `error` is set and the script never runs. Test `error` first:

```typescript
// output is a WorkflowOutput
if (output.error) {
  console.error("Workflow did not start:", output.error);
} else {
  console.log("Started, result comes later for task", output.taskId);
}
```

If `error` is absent, wait for the task completion to get the outcome.